**Q: I just joined a housing clinic and heard there's a Claude tool for case memos. What does it actually hand me?**

That is the `memo` skill in the legal-clinic plugin, Claude for Law School Clinics, in Anthropic's GitHub repository anthropics/claude-for-legal. It produces a case analysis memo laid out in IRAC form (Issue, Rule, Application, Conclusion) with the research gaps flagged. Its own description calls the result "the scaffold, not the analysis," so you get a structure to work through and the reasoning is left for you to write. The skill is meant for law clinic students who need to scaffold a case analysis memo, write up their analysis, or build an IRAC memo for a case.